Checking components for naming problems, token use and hardcoded values does not require building an audit structure from scratch in Claude Cowork. The Design plugin includes a command that arrives set up for exactly those three checks, and the same command can also document a design system or extend it. That command is `/design-system`. Users whose admin controls plugins may find that the Design plugin has not been made available to them yet.